**Q: My `@zoom/rtms` process dies with a segmentation fault. I suspect my old Node install is to blame. Am I on the right track?**

You are. The RTMS SDK quickstart in the partner-built Zoom plugin (anthropics/knowledge-work-plugins) lists a segmentation fault among the common issues with `@zoom/rtms`, the official SDK for receiving Zoom RTMS media. Its fix is to upgrade to Node.js 20.3.0 or later, and it recommends Node.js 24 LTS. The installation step carries the same requirement:

```bash
# Requires Node.js 20.3.0+ (24 LTS recommended)
npm install @zoom/rtms express
```

Any Node.js release older than 20.3.0 is below the SDK's stated minimum, so check which version is running the process and upgrade it.